**`span.model_request_end` in Claude Managed Agents**

`span.model_request_end` is the event that carries usage for a session in Claude Managed Agents, the hosted service in which Anthropic runs the agent loop and each run is called a session. A client that reads the session's event stream finds usage reported on events of this type, so usage-tracking logic belongs in the branch of the loop that handles them.